# Symptom: setup reran on Docker Compose, but the MCP tunnel kept its old CA

**Applies to:** a Claude Enterprise MCP tunnel on Docker Compose, deployed with no certificate supplied (`--register-ca` on the `setup` service).

**What you see:** the setup log ends with `init completed successfully`, yet the certificate authority (CA) fingerprint matches the earlier one.

**Likely cause:** setup writes its CA and the proxy's server certificate to `data/`, and it keeps any CA that it finds there. Getting a new CA means deleting the stored one first.

**Before deleting**

- Work on the first host, in the install's deployment directory.
- Compare the `setup` service and `.env` with the reference deployment. Only your own values, forward proxy lines and a `COMPOSE_PROJECT_NAME` line may differ.
- Confirm that the tunnel has room for another CA under its limit of two.
- Record the old fingerprint.
- Get a setup token from an Owner, who creates it under **Setup tokens** in claude.ai.

**Fix**

Remove the CA files. This is permanent, and nothing renews the server certificate until setup passes, so keep the token ready to paste.

```bash
sudo rm data/ca.crt data/ca.key
```

Run setup at once:

```bash
(
  printf 'Setup token: '; read -rs API_TOKEN; echo
  export API_TOKEN
  docker compose run --rm -T -e API_TOKEN setup </dev/null
)
```

**Verify**

Confirm that the stored CA signed the stored server certificate:

```bash
sudo openssl verify -no-CApath -no-CAstore -CAfile data/ca.crt data/tls.crt
```

An `OK` lets you go on to serving the new certificate. With any other output, stop and leave every CA and token unrevoked.